**Design note: what an internal model catalog records for Claude Fable 5**

An internal catalog that lists the Claude models a company uses can either copy facts or point to where Anthropic publishes them. This design stores a short summary for each model and a link beside it. The entry for Claude Fable 5 (`claude-fable-5` on the Claude API) shows the approach.

**Lifecycle field.** The summary reads "Active (legacy), released June 9, 2026, retirement not sooner than June 9, 2027; Claude Fable 5.2 is the current Fable model." The link goes to platform.claude.com/docs/en/about-claude/model-deprecations. That Claude Platform page, titled "Model deprecations", gives lifecycle status and retirement commitments for all Claude models, so every catalog entry can reuse the same address.

**App system prompt field.** Some employees work with Claude Fable 5 on claude.ai or in the Claude apps. In those products the model uses a system prompt, and Anthropic makes its text public. The catalog links to platform.claude.com/docs/en/release-notes/system-prompts/overview, the system prompts area of the Claude Platform release notes. The field label names claude.ai and the Claude apps, since those are the products the published prompt is described for.

**Safety field.** This one points to the system card, the document holding safety evaluations and deployment decisions. The schema lets several models reference one card, because the card for Claude Fable 5 also covers Claude Mythos 5.

The two fields that begin with "system" in Anthropic's naming get distinct labels in the catalog, "App system prompt" and "Safety", so that readers do not open one while looking for the other.